Say an agent must post to Slack with Alice's account, and you would prefer neither to host a secret store nor to resend her token with each API call. Claude Managed Agents, currently in beta, covers this with a register-once pattern. Her credentials go into a container created for her, and the container's ID is supplied when the session is created. That per-user container is called a vault, and each entry added to it, such as her Slack OAuth token, is a credential.